According to the brief-section-drafter skill in Anthropic's claude-for-legal repository, the hardest citation errors to catch are cases of partial support. Partial support means a cite backs part of a claim but not all of it. The skill prescribes a three-part method for finding these errors: read the proposition the brief makes, read what the cited authority actually holds, and compare the two element by element.